It works from a laptop and fails in production: a surf-forecast chatbot on Claude Opus 5.6 gets a 400 ending `block_binding: Extra inputs are not permitted`. The developer had just added an option to discard saved reasoning that no longer matches an edited conversation, and the company's proxy forwards only headers on its allowlist.

The option is `thinking.block_binding.prefix_mismatch_behavior`, set to `"drop_block"` to recover from the history-editing 400 on thinking blocks. It is a beta field. Sent without its beta header, it produces exactly this error. The request needs both parts, so the proxy must let the header through:

```
anthropic-beta: thinking-binding-controls-2026-08-01
thinking.block_binding.prefix_mismatch_behavior: "drop_block"
```

The `thinking-binding-controls-2026-08-01` beta is available on the Claude API, Claude Platform on AWS, Bedrock and Vertex. Availability on Foundry is unconfirmed.